Six numbered charts are listed for pages 2 through 5 of the earnings update, with two or three to be embedded in each two-page range. Charts 1 to 3, for pages 2-3, show revenue by quarter, earnings per share by quarter and margin trends. Charts 4 to 6, for pages 4-5, show trends in key metrics, guidance versus Street estimates, and revenue split by segment or geography. The list comes from `report-structure.md`, the template of the earnings-analysis skill in Anthropic's anthropics/financial-services repository.